**Q: Honestly, there's one subject I keep putting off. If I admit that to the law-student plugin in claude-for-legal, will it make me spend more time on it?**

Yes, that is the intent. Part 3 of `/law-student:cold-start-interview`, which takes about a minute, asks three questions: what comes easy, what's hard, and what you keep not studying. About the last one the skill says, "Everyone has one. That's the thing to drill." Your answers feed `/law-student:study-plan` and `/law-student:bar-prep-questions`, where weak areas and avoided subjects receive more scheduled time and more drill sessions than the subjects you're strong in.